For Claude to search Synapse or fetch metadata from it, Claude needs a link to that outside service. Remote connectors are the Claude capability that supplies this link. Sage Bionetworks' Synapse.org integration relies on that capability, so a researcher who wants Synapse data in Claude gets it by adding Synapse.org as a connector and authenticating with a Synapse.org account.